A fixed two-minute pause sits in the middle of the removal script for a museum's exhibit-cataloging agent, placed there in the hope that cleanup is finished by then. The agent runs on self-hosted Claude Managed Agents on Kubernetes, and the script has already stopped the dispatcher and deleted the sandboxes.

The uninstall has a direct check that replaces the guess. Repeat this command until the sandboxes, their pods, and their volumes no longer appear:

```bash
kubectl -n cma get sandboxes,pods,pvc
```

Any `cma-egress` pods are the exception. They remain until the charts and namespaces are removed, so the script should not wait for them to disappear.

Once the rest is gone, uninstall both charts and delete both namespaces:

```bash
helm uninstall cma --namespace cma
helm uninstall cma-server --namespace cma-server
kubectl delete namespace cma cma-server
```

Everything left in those namespaces, including Secrets and any database, is deleted with them.